A software vendor is planning a backfill of the Claude Code conversations that engineers ran on their laptops, and the developer needs to know how long transcripts stay available before choosing a schedule.

Those are local sessions, returned to Claude Enterprise organizations by the Compliance API at `/v1/compliance/apps/sessions/local`. How long a local session transcript is retained depends on the organization's configuration:

| Configuration | Retention |
| --- | --- |
| Default | 6 years |
| A finite custom conversation retention period is set | That period |
| HIPAA readiness is enabled | 30 days |

Before relying on the 6-year figure, the developer should check with an administrator whether either of the other two cases applies. With a 30-day window, a quarterly job would find that older transcripts had already expired. These periods describe local sessions only; remote session transcripts have no default retention period.